**Claude B's three checks on a freshly written Skill**

Claude B, a fresh instance of Claude with a new Agent Skill loaded, is given related use cases while the developer watches for three things: whether it finds the right information, whether it applies rules correctly, and whether it handles the task successfully. If it struggles or misses something, the developer reports the specifics to Claude A, the instance that helped write the Skill, such as a forgotten Q4 date filter along with the idea of adding date filtering patterns.